An invalidator, in Claude prompt caching, is the particular thing that breaks a cache that had been working. Hunting it down is the right response whenever cache reads drop in an app's usage fields. The hunt depends on a point of comparison: the developer has to know what a healthy cache loop looks like in those same fields, such as a nonzero `cache_read_input_tokens` in Claude API responses, in order to recognize that reads have fallen.